**Q: What does `url_sources` do on a Bedrock agent's web fetch tool, and what happens if I leave it out?**

It determines which sources contribute URLs that the tool may fetch, and leaving it out allows every source. The attribute is optional and belongs to the `web_fetch` entry under `tools.agent_toolset_20260401.configs` in the Anthropic Terraform provider's `anthropic_beta_bedrock_agent` resource, which defines a Managed Agents agent on Amazon Bedrock. Three optional nested attributes cover the sources. `client_tool_results` handles URLs from custom tools' results, `server_tool_results` handles URLs from the results of the `web_search` and `web_fetch` tools, and `user_input` handles URLs in the text of user messages. Each of the three defaults to "all".